Only some uploads on claude.ai can be sent to a Claude Enterprise organization's AI security server for a verdict, so an administrator shouldn't assume that every file gets inspected. For the files that are covered, the check takes place on Anthropic's servers ahead of storage, provided that the organization has turned on **Check files**. This beta capability is file checks, and the Inference hooks event behind it is `file`.